A warehouse coordinator wants Claude to operate the inventory program on her PC for her. Dmitri, who handles IT for the company's Claude Team organization, likes the idea for the office but not for the company-managed machines on the loading dock.

The feature is Computer use, a beta setting in Organization settings > Capabilities that applies to the unified Claude experience. It lets Claude use a user's computer through Claude Desktop. It is off by default and is rolling out to organizations gradually, so Dmitri's organization may not have it yet.

For the dock machines, he uses a device policy for Claude Desktop, configured in the company's device management (MDM) tool rather than in Claude's organization settings. On managed computers, that policy can turn off computer use, and it can also disable local MCP servers and desktop extensions.